A tax preparation assistant got permission to run large background jobs this morning, yet a tester continuing yesterday's conversation sees no change in what it can do.

Nothing is broken. In Claude Managed Agents (beta, header `managed-agents-2026-04-01`), a session copies the agent's dynamic workflows setting at the moment it is created. Dynamic workflows let the agent write programs that run many agents in the background, and they are controlled by `workflows` in the `multiagent` block. Editing that setting later, in either direction, leaves existing sessions as they were. To test the new configuration, create a fresh session with the updated agent, here in the Python SDK:

```python
session = client.beta.sessions.create(
    agent=agent.id,
    environment_id=environment.id,
)
```

The `workflows` setting belongs to the `multiagent_20261001` type, which is not available on Amazon Bedrock.